# Choosing a content block for reference material (Claude Messages API)

The Claude Messages API (`POST /v1/messages`) offers several block types for material that accompanies a prompt. The form of the material decides which one to send.

**You have a picture.** Send an `image` block. Its `source` can be base64 data, a URL or a `file_id`. With base64, the only accepted `media_type` values are `image/jpeg`, `image/png`, `image/gif` and `image/webp`.

**You have a PDF or a body of text.** Send a `document` block and pick one of five sources:

| What you hold | Source `type` | Other source fields |
|---|---|---|
| PDF bytes | `"base64"` | `data`, `media_type: "application/pdf"` |
| Plain text | `"text"` | `data`, `media_type: "text/plain"` |
| A string, or a mix of text and image blocks | `"content"` | `content` |
| A link to a PDF | `"url"` | `url` |
| A file identifier | `"file"` | `file_id` |

A document can also take four optional fields. These are `title` (1 to 500 characters), `context` (a string of at least 1 character), `citations` (an object with an optional `enabled` boolean) and `cache_control`.

**You have a search hit.** Send a `search_result` block. It needs a `content` array made of text blocks, a `source` string and a `title` string, and it accepts optional `cache_control` and an optional `citations` configuration.

```json
{
  "type": "search_result",
  "source": "https://example.com/help/returns",
  "title": "Returns",
  "content": [{"type": "text", "text": "Items can be returned within 30 days."}],
  "citations": {"enabled": true}
}
```

Two differences are easy to miss. The `title` is optional on a document and required on a search result. The `source` is an object on an image or a document and a plain string on a search result.